Rewriting a TypeScript refusal-fallback sample into C# by hand is the wrong route to exact Claude API syntax. The C# SDK has runnable programs of its own at `https://github.com/anthropics/anthropic-sdk-csharp`, and those show how the code is written in C#. The advice applies to any pair of Anthropic SDK languages: go to the target language's repository and read its `examples/` directory. Only Rust lacks refusal-fallback programs there.